Middle managers, who keep engineering teams aligned and productive, have been overlooked by a tools market that mostly gives analytics dashboards to VPs and CTOs or coding assistance to individual contributors. That is the assessment of COO Jake Brereton, who said his company is moving toward this layer with Claude in Amazon Bedrock as its backbone. His company, profiled in an Anthropic case study, is LaunchNotes, the maker of Graph.